**Piping text into a Claude Code cloud session**

When the follow-up you want to send to a Claude Code cloud session is produced by another command, it doesn't have to be passed as an argument. The usual form is `claude -p "your message" --cloud <session-id>`, but the same message can arrive through a pipe. On a machine signed in with `claude auth login`, feed stdin to `claude -p --cloud` followed by the session's ID:

```bash
echo "Fix the failing lint step" | claude -p --cloud <session-id>
```